The button is already on screen: a ski resort's operations manager can tap Yes or No when the agent wants to close a lift. What the developer lacks is a way to pass that tap back to the paused agent.

A Claude Managed Agents session takes the answer as a `user.tool_confirmation` event. With the Python SDK's async beta sessions interface, `call` being the tool-use event that is waiting:

```python
await sessions.events.send(
    session.id,
    events=[{
        "type": "user.tool_confirmation",
        "tool_use_id": call.id,
        "result": "allow" if approved else "deny",
    }],
)
```

`tool_use_id` carries the ID of that tool-use event, and `result` is `"allow"` or `"deny"`. If nobody is watching the run, send `deny`, and never allow every paused call automatically. Permission policies on custom tools need `anthropic` 2.19.0 or later.